**What files should I give Claude Cowork before asking for campaign copy, and where do the drafts end up?**

Gather three things in one folder on your machine: the campaign brief, the brand guidelines, and two or three of your best-performing past pieces. Then point Claude at that folder, which becomes the working folder. It might look like this:

```
Content / Spring-Launch
  campaign-brief.docx
  brand-guidelines-2026.pdf
  top-performing-examples.docx
```

Claude reads from the folder, so each asset is written against your real references. The drafts go back to the same folder: every asset is saved as a separate file, next to the brief and guidelines it was written from.